A study-notes app uploads lecture handouts for use with Claude. One service adds and removes handouts. A small admin page only has to show what is stored, and its developer wants to grant the least access that works.

On Claude Platform on AWS, the file routes map to four IAM actions under the `aws-external-anthropic` prefix:

| Route | IAM action |
| --- | --- |
| `POST /v1/files` | `CreateFile` |
| `GET /v1/files` | `ListFiles` |
| `GET /v1/files/{id}` | `GetFile` |
| `GET /v1/files/{id}/content` | `GetFile` |
| `DELETE /v1/files/{id}` | `DeleteFile` |

The upload service takes `CreateFile` and `DeleteFile`. The admin page needs `ListFiles` for its list. Adding `GetFile` would authorize both a file's metadata and its content download, so a principal with read-only access can download file bytes. CloudTrail classifies every file action as a Data event (high-volume, data-plane).